**Q: I assumed the prompt at the bottom of a document-critique playground simply dumps every suggestion, whatever I clicked. Isn't that how it works?**

No. In the playground plugin's document-critique template, from Anthropic's claude-plugins-official repository, the prompt output is generated only from approved suggestions and user comments. This is the text that you copy back into Claude after reviewing a document.

The prompt is organized into three groups. Approved Improvements holds the suggestions you accepted. Additional Feedback holds items that weren't approved but have comments. Rejected lists declined items for context only. The area also has a copy button, which shows "Copied!" as feedback when you use it.